A translator who pays for Claude Pro wants a copy of two years of conversations for her own files. Her brother uses Claude through his employer's Team plan and wants the same thing, but he can't find a way to get it.

Both of them need a Claude data export, and their plans treat it differently. Exports are available to individual Claude users on the Free, Pro, Max, and Ultra plans, so the translator can request hers without anyone's approval. On a Team or Enterprise plan, a member can export their own data only after an organization Owner or Primary Owner turns the option on. Her brother has to ask one of those owners first. Primary Owners themselves export the whole organization's data instead of a personal copy.